**Repeating the pin request with an unchanged ID**

`POST /v1/organizations/plugins/{plugin_id}` with the ID that is already served is not a no-op in the Claude Enterprise Plugins API. Every successful call sets the pin through the API again and cancels any wait. A pin keeps members on one chosen version while new uploads are stored without being served. It always holds back the pipeline's own uploads, but a version saved by an administrator in claude.ai is not always held back. A release pipeline therefore makes this call on each run, including runs without a promotion.